A user's click is what sets an action running in the email-agent demo that Anthropic publishes in anthropics/claude-agent-sdk-demos for local development only. By the time the button appears in the chat, the agent has already filled in the parameter values that match the user's situation, and the operation executes with those values. The button represents an action instance. Behind it sits the action template, the reusable definition written with the action-creator skill, which does nothing by itself until it has been given parameters and clicked.